Under Enterprise Frontier Safeguards, which Anthropic offers in beta, Safety Correspondence groups three items: Safety Cases, Safety Notices, and the Safety Case Responses that come from you. None of them ever contains your prompts or responses. It's one of the three data categories that can go into a customer-owned bucket, and its readers are your team and Anthropic.